`telegram-group-discussion-prompt` is a drafting skill in the Telegram Posts Skills - Automations.app plugin, which is listed on the Claude marketplace. It writes Telegram group discussion starters, community questions, member Q&A openings, or linked channel discussion prompts. According to the plugin's listing, these drafts invite participation that is both relevant and voluntary.